**Avoiding doubled hours when fixing a Gusto time entry**

Hours get recorded twice in Gusto when a correction is sent with the default `on_existing` value, `add`. Anthropic's small-business plugin says a fix needs `update` plus a `shift_id`: the top-level timesheet id for third-party tracking (not the nested entry id, which refuses), or the shift's id under `shifts` for native tracking. Every write also needs `company_uuid`, an IANA `timezone`, past ISO8601 values with an explicit UTC offset for `shift_started_at` and `shift_ended_at`, and a `company_member_uuid` obtained from `list_time_records`, which is not an employee uuid. These requirements belong to the tool `record_time`.